A reviewer looking for the text of a prompt or a response will not find it in a Safety Case, a Safety Notice, or a Safety Case Response, because these items never contain prompts and responses. In Enterprise Frontier Safeguards (EFS, in beta), your team reviews Safety Cases, and the Safety Case Responses are yours. The data category that holds all three items is Safety Correspondence.